**What `stop_reason: "tool_deferred"` means in the Agent SDK**

A result message in the Claude Agent SDK with `stop_reason` equal to `"tool_deferred"` signals that the turn ended with a tool call put off, and that your application can resume that call later. The cause is a `PreToolUse` hook, a Python or TypeScript callback that runs when the agent requests a tool. Of the decisions such a hook may place in `hookSpecificOutput` (the others being `"allow"`, `"deny"` and `"ask"`), the one that produces this result is `permissionDecision: "defer"`.